A general counsel at a logistics company receives a finished chart of a contract claim late on a Friday. She sees the counts and the gaps, and her next question is what her choices are now.

The `/claim-chart` skill in Anthropic's claude-for-legal `litigation-legal` plugin tells Claude to end with a next-steps decision tree, as defined in the `## Outputs` section of the plugin's CLAUDE.md file. The tree has five default branches: draft the X, escalate, get more facts, watch and wait, and something else. The skill calls these "a starting point, not a lock-in," and instructs Claude to customize the options to what it just produced, so the branches she sees should reflect her chart.

Choosing among them is her job. The skill puts it this way: "The tree is the output; the lawyer picks."